`sandbox.credentials.preset` is a Claude Code managed setting that mattered for third-party (3P) deployments of Claude Desktop from v18.57950.2 (2026-12-09). That release stopped sandboxed commands in the Code tab from reading saved SSH and cloud logins, wherever Claude Code's own settings turn on the sandbox. To keep that access, administrators had to set two values in Claude Code's managed settings: `sandbox.credentials.preset` to `"none"` and `parentSettingsBehavior` to `"merge"`.